The head of a small research boutique is planning the firm's first full-length report on a new stock. Before assigning work, she wants a standard running order of chapters, so that valuation does not end up ahead of the industry discussion by accident.

Page 2 of the Equity Research Initiation Report Template, which belongs to the initiating-coverage skill in Anthropic's anthropics/financial-services repository, is a table of contents. It lists eight main sections in this order, with their starting pages:

1. Executive Summary (1)
2. Investment Thesis & Risks (3)
3. Company Overview (6)
4. Growth Outlook & Drivers (13)
5. Financial Analysis & Performance (16)
6. Industry Overview & Competitive Landscape (21)
7. Valuation Analysis (27)
8. Appendices & Disclosures (31)

Valuation Analysis therefore comes after both the financial and the industry chapters, and just before Appendices & Disclosures.